A contractor inherits the online ticket shop of a small theatre. The payment code is years old, and he needs to decide whether to extend it as written or build the new payment page another way.

The Stripe plugin for Claude takes a position on this choice. According to its listing in the plugin marketplace on claude.com, the plugin steers developers toward two options, Stripe-hosted checkout and Payment Element. It also warns against legacy patterns, and the example the listing gives is the Charges API.

If the theatre's code relies on the Charges API, it uses a pattern the plugin warns against. This fits the plugin's stated purpose of helping developers avoid deprecated APIs and follow Stripe's recommended patterns. The contractor can install the plugin and ask Claude about Stripe best practices before writing the new page.